Hana maintains internal software for a chain of bookshops. She knows which tools Claude should get, but staring at a blank TypeScript file she cannot tell where the server object lives or where the tools get declared when the code runs on Cloudflare Workers.

The `build-mcp-server` skill in Anthropic's mcp-server-dev plugin uses a three-part pattern. First, a class such as `MyMCP` extends `McpAgent`, Cloudflare's wrapper, imported from `agents/mcp`. Second, the class's `server` property holds a new `McpServer`, imported from `@modelcontextprotocol/sdk/server/mcp.js`. Third, tools are registered with `this.server.registerTool()` inside `async init()`.

```typescript
import { McpServer } from "@modelcontextprotocol/sdk/server/mcp.js";
import { McpAgent } from "agents/mcp";

export class MyMCP extends McpAgent {
  server = new McpServer(
    { name: "my-service", version: "0.1.0" },
    { instructions: "Prefer search_items before get_item — IDs aren't guessable." },
  );

  async init() {
    // this.server.registerTool() calls go here
  }
}
```

Hana puts each bookshop tool inside `init()`.